**Correcting frequent mistakes in a Claude Code plugin manifest**

A `version` of `"1.0"` is invalid in a Claude Code plugin manifest because it is not in MAJOR.MINOR.PATCH form. Similarly, `"hooks/hooks.json"` lacks its `./` prefix, `"/Users/name/commands"` is an absolute path, and the name `"My Plugin"` has spaces where kebab-case is expected. These are the four common validation errors that the plugin-dev manifest reference lists for `plugin.json`. With each fix applied, the fields read:

```json
{
  "name": "my-plugin",
  "version": "1.0.0",
  "commands": "./commands",
  "hooks": "./hooks/hooks.json"
}
```